**Limited access** is the default network access level of a new environment used for Claude Tag sessions, the Slack channel work that Claude runs in sandboxes. The level already covers a documented set of package registries and developer hosts, so those hosts are reachable from an Anthropic-hosted sandbox without a separate allowed domain. An admin sets an environment's level from the **Cloud environments** page in admin settings at https://claude.ai/admin-settings.